Streaming, switched on with `stream: true`, is unavailable for a prompt cache pre-warm on the Claude API. A pre-warm is a request with `max_tokens: 0` that writes the cache before real traffic arrives, and adding streaming to it returns `invalid_request_error`. This holds even if every real request streams. In the Python SDK call below, where `SYSTEM_PROMPT` is the shared prompt text, streaming is left out:

```python
client.messages.create(
    model="claude-opus-5-6",
    max_tokens=0,
    system=[{
        "type": "text",
        "text": SYSTEM_PROMPT,
        "cache_control": {"type": "ephemeral"},
    }],
    messages=[{"role": "user", "content": "warmup"}],
)
```

Add the real traffic's `thinking` and `effort` values to this call so that the entry matches.